A nurse reviewer at a commercial health plan keeps seeing the AI tool hold requests for more information and wonders what it takes for it to recommend approval.

The tool is the Prior Authorization Review Skill from Anthropic's anthropics/healthcare GitHub repository, and its rules sit in `references/rubric.md`. In the decision table for Lenient Mode, the skill's default policy, exactly one row leads to APPROVE: all required criteria are MET. The reason given is "Clinical evidence supports medical necessity." The remaining rows, covering an unverified provider, invalid codes, criteria that are NOT_MET or INSUFFICIENT, and unclear cases, lead to PENDING; a missing coverage policy leads to PENDING or continue. An APPROVE from the skill is still a draft recommendation, and an appropriate professional reviews and confirms it before it becomes a final decision.